A studio director at a game developer has writers chatting with Claude, producers running Cowork tasks, and engineers coding in terminals. He wants each title's spend reported separately and wonders which work gets counted.

Claude Enterprise reports spend by project, which project tags then label with his codes, for this work in eligible organizations:

- Chat in a project
- The unified chat and Cowork experience in a project
- Cowork tasks on a user's computer, with Claude Desktop 3.6556.1 or later and one project picked for the task
- The new version of projects (beta), with limits
- Claude Code in the terminal or on desktop, only after its project is set

Claude Code requires version 2.1.305 or later (2.1.318 for the new version of projects), or Claude Desktop 3.6556.1 or later. His engineers need to update and set the project before their coding counts toward a title.